An update through `POST /v1/agents/{id}` is how an existing Claude Managed Agents (beta) agent gets new behavior, and it is used instead of creating another agent. One exception applies. If the agent is managed with `ant apply`, the CLI command that syncs an agent from a file, edit that file and re-run the command. Updating such an agent outside its files makes the next `ant apply` refuse to run.